**Q: Max results per call when listing a role's permissions (Claude API, compliance endpoint)?**

1000. The List Compliance Role Permissions endpoint, `GET /v1/compliance/organizations/{org_uuid}/roles/{role_id}/permissions`, accepts an optional numeric query parameter called `limit` that caps how many results come back. Its allowed range is 1 to 1000, and leaving it out gives you the default of 500.

To ask for the largest page:

```
GET /v1/compliance/organizations/{org_uuid}/roles/{role_id}/permissions?limit=1000
```

If more permissions exist than the response holds, the `has_more` field tells you so, and you fetch the rest by passing the response's `next_page` token as the `page` query parameter.